IDs beginning with `ocon_` are turning up in the database of a design-feedback tool. Some belong to agencies that pay for their own Claude usage, and others belong to individuals who only signed in with Claude. The developer wonders whether one table column can describe both.

Each of those IDs names a connection, which in Claude Platform OAuth (beta) is the record of a link to the app. There are two kinds, and they join different things. A customer's connection ties that customer's Claude organization, its organization account with Anthropic, to one of the developer's user profiles, the records that stand for customers. A sign-in connection ties a person's Claude account to the app.

Recording the kind next to the ID is useful, since a sign-in connection's access token can't bill anyone. Stored IDs also serve later: the revocation endpoint, `https://auth.claude.com/v1/oauth/revoke`, accepts a `connection_id`.